Screenshots are how a tax-season scheduling tool has tracked workspace identifiers so far: someone photographs the Claude Console, and someone else retypes the value into the AWS KMS key policy. The developer would like an internal tool to fetch the value directly.

The Get Workspace endpoint on Claude Platform provides it. Its response includes `compartment_id`, the workspace's compartment ID. This is the same value that the Console shows as **Compartment ID** under **Encryption key** on the Data retention page.

The tool calls Get Workspace for each workspace that uses the key, takes `compartment_id` from each response, and places the values in the `kms:EncryptionContext:anthropic:compartment_uuid` list of the `AllowAnthropicCMEKCrypto` statement. That optional condition for Anthropic CMEK blocks any unlisted workspace from using the key. Each ID has to reach the policy before the key is attached to its workspace, so a new workspace is created without the key first.